**All jobs are done: can the entry be dropped?**

Every async call in a Claude API conversation has finished, and it's tempting to trim `tools`. The history still matters, though. As long as `messages` hold a running result (the reply that marked a call as in progress) or a late result (output delivered afterward), the request must have an entry for the wait tool, type `wait_20261101`. The start of the conversation has a matching guideline: declare the wait tool on the first request, since a later addition alters `tools` and so affects prompt caching and preserved thinking. This applies on models that support async tools.